**StubHub and Claude: the sequence of adoption**

Anthropic's case study of StubHub gives no calendar dates for these stages, but it describes an order of events.

1. **The problem.** Ticketing runs on strict deadlines, unlike traditional e-commerce, and fans who ask for help are often hours or minutes from the start of an event. Traditional support models could not cut response times while holding service quality on order tracking, ticket access and last-minute policy questions.

2. **Model selection.** StubHub ran A/B tests, meaning side-by-side comparisons on measured outcomes, across multiple AI models. Timothy Addison, Engineering Org Chief of Staff at StubHub, called the choice of Claude "entirely data-driven" and said Claude consistently gave the best case resolution rates and customer satisfaction scores. The model versions compared are not identified.

3. **First launch.** StubHub's first Claude use case went live within six weeks.

4. **Iteration.** Addison said the work "evolved into a continuous improvement loop—constantly refining, expanding, and optimizing the experience." He credited the Anthropic team's support, expertise and responsiveness with helping StubHub move quickly.

5. **Expansion to engineering.** When the case study was written, StubHub's engineers were trialing Claude Code to help developers write, edit and fix code. Customer support was still the primary use case. The case study calls this a dual AI approach: higher employee productivity on one side and transformed customer experiences on the other.

6. **Planned work.** The roadmap listed intuitive search that understands user intent, AI-powered event discovery, dynamic pricing tools and intelligent buying assistants. Addison said StubHub saw its collaboration with Anthropic "expanding across our entire business."